No connected tool is required to get a company policy explained by the human-resources plugin in the anthropics/knowledge-work-plugins repository. A user who has only the employee handbook can paste it in and have Claude search the text, or can simply put a policy question in ordinary words, and the answer is meant to come back clear and free of jargon. This is the standalone mode of the `/policy-lookup` command.